At a climbing gym, several employees share one office laptop. When the manager opens payment setup for a route-description writer, the browser is still using a coach's personal Claude account. The developer wonders whether his app can preselect the manager's work account.

It can't. The setup is the approval for Linked billing, the Claude API beta feature that has a customer's Claude organization pay for an app's usage. The approval page on `auth.claude.com` uses whichever Claude account is signed in to the browser. The OpenID Connect parameters `login_hint` and `prompt=select_account` don't change that account.

The remedy is on the approval page itself, which displays the signed-in account and lets the person switch. The developer can tell customers to check the displayed account before going further.